A client-side prefix diff compares the system prompt, tools and messages of consecutive Claude API requests to spot edits that break preserved thinking, the match between a replayed `thinking` block and its conversation. It has blind spots: media bytes behind a URL, and edits in any part of the request that the capture omitted. It can also flag changes that the API tolerates. The API's response suffers from neither weakness, which makes the response the only ground truth.